Picture a review job spread over many independent files, where a strong Claude model should plan and combine results while less expensive models work through the pieces. This needs a lead agent, a set of agents that it may call, and a separate model choice for each. On the Claude Platform, those are configured as an orchestrator agent and its subagents through multiagent orchestration, a feature of Claude Managed Agents.